OpenTelemetry export from the Claude API, which sends spans for model requests and tool uses to an observability platform, lists twenty supported models:

- Fable: `claude-fable-5-2`, `claude-fable-5-1`, `claude-fable-5`
- Mythos: `claude-mythos-5-2`, `claude-mythos-5-1`, `claude-mythos-5`, `claude-mythos-preview`
- Opus: `claude-opus-5-6`, `claude-opus-5-5`, `claude-opus-5`, `claude-opus-4-8`, `claude-opus-4-7`, `claude-opus-4-6`, `claude-opus-4-5-20251101`
- Sonnet: `claude-sonnet-5-6`, `claude-sonnet-5-5`, `claude-sonnet-5`, `claude-sonnet-4-6`
- Haiku: `claude-haiku-5-5`, `claude-haiku-4-5-20251001`